**`TextBlockParam` as the model for one-value `type` fields**

`TextBlockParam` had no single-member enum for its `type` even before Claude API version `2026-10-21`. The SDK versions for that API version extend its design to other required fields that can hold only one value, nearly all on beta classes. In Java v3 such a field is a `JsonValue` that the builder fills in. The PHP SDK makes it a string whose default is the one value, as on `Anthropic\Messages\TextBlockParam`. Ruby v2 declares it as a constant, as on `Anthropic::TextBlockParam`.